Behavior comes before speed in the first pass of the toml 0.10.2 migration from Python to TypeScript. An agent that knows its translation is slow leaves a `PERF(port):` marker and continues instead of optimizing. It also keeps the original shape: one TypeScript file per Python file, identical function and class boundaries, identical control flow. This structure-preserving posture, which casts the agent as a translator and not an improver, is set by `examples/run1-toml/RULEBOOK.md` in the repository anthropics/code-migration-kit-with-claude-code.